**Q: How can I tell whether our org's Remote Control setting actually reached a given machine?**

Run this on the machine in question:

```bash
claude doctor
```

Look for the `Organization policy` line in the output. It says where Claude Code loaded the policy from, or why the policy didn't load. This check requires Claude Code v2.1.261 or later.

If you are already inside a running Claude Code session, `/status` shows the same `Organization policy` line when the policy didn't load. To see where a successfully loaded policy came from, use `claude doctor`. The setting itself is the organization-wide Remote Control switch that an Owner controls in Claude Code admin settings on Team and Enterprise plans.